After a hard look at what could go wrong, a postdoc starting her own lab must decide what happens to her proposal: fix it, reshape it or drop it.

Those are the three options in Phase 8, Revised Project Plan, of the risk assessment skill in Anthropic's Bio-Research plugin. The skill tells Claude to help create the revised plan based on the risk analysis.

**Option A: De-Risk the Current Plan.** She reorders experiments to test high-risk assumptions early, adds complementary approaches and designs multiple-candidate strategies.

**Option B: Reframe the Project.** She adjusts scope while maintaining impact, changes the biological system or modifies the technical approach.

**Option C: Pick a Different Project.** The skill says the honest answer is sometimes "This has too many miracles."

Its rule of thumb bears on the choice: with a risk level 5 assumption (under 10% confidence) three years out, pick another project.